**Briefing for a sales team: questions about Reprise**

*What is Reprise, and where is it listed?*
It is a plugin on the Claude marketplace, found at claude.com/marketplace/plugins/reprise, intended for building product tours and live sales demos.

*How does it create a demo?*
The marketplace description reads: "Inject demo data and capture screens to create interactive product demos." Data injection and screen capture are therefore the two activities that the listing names.

*Does a demo have to be presented on a call?*
According to the listing, it does not. Live use on a call is one option. The other is external sharing, where the demo comes with an AI-powered avatar acting as a tour guide.

*Which listed tools carry the word "injection"?*
Seven tool names on the Reprise listing start with the prefix `injection_`, and they divide into three groups by their second word. The adapter group holds `injection_adapter_read` and `injection_adapter_write`. The capture group holds `injection_capture_analyze`, `injection_capture_build` and `injection_capture_inspect`. The dataset group holds `injection_dataset_add_sources` and `injection_dataset_create`.

*Does the listing explain what each of those tools does?*
The marketplace page gives the tool names as a plain list. Its descriptive text covers the plugin as a whole: injecting data, capturing screens, and then presenting the result on a call or sharing it with the avatar guide.